An archive that is 9 MB on disk but expands to 41 MB is too large to upload as a custom Agent Skill on the Claude API. The number that counts is the expanded size of everything in the Skill folder, summed across files, so neither the compressed size nor the size of any single file decides the outcome. The rule involved is the maximum Skill upload size: 30 MB, all files combined, uncompressed.